# How to Confirm That a Pitch Deck Table Is a Real Table

The PowerPoint XML Reference in the pitch-deck skill of Anthropic's Pitch Agent (repository anthropics/financial-services) makes one check mandatory: after creating any table, you must verify that it is an actual table object and not text laid out with separators.

**Step 1: Test it in code.** Using the python-pptx library, loop over the slide's shapes and test each one's `has_table` property.

```python
for shape in slide.shapes:
    if shape.has_table:
        print(f"✓ Found table: {len(shape.table.rows)} rows, {len(shape.table.columns)} columns")
```

A genuine table prints a line with its row and column counts.

**Step 2: Check it visually.** The reference lists these signs under visual verification in an exported image. Columns should align perfectly whatever the length of their content, cell borders should be consistent, and selecting the table should select all of its cells as one unit.

**Step 3: Look for failure indicators.** Any of the following means that you have created text, not a table:

- `|` characters are visible between values.
- Columns fall out of line when content length varies.
- Tab characters (`\t`) provide the spacing.
- Several text boxes have been arranged to resemble a table.

The reference gives three reasons for this strictness. A recipient cannot edit a text-based "table," it will misalign when fonts change, and it signals amateur work. Its conclusion leaves no exception: "There is no acceptable use case for pipe/tab-separated tabular data in a pitch deck."